**Input of the `Edit` tool (Python Agent SDK)**

`Edit` is the Claude Agent SDK tool that replaces text in a file. In the Python SDK, its input has `file_path`, the absolute path of the file to modify, `old_string`, the text to replace, and `new_string`, the text that takes its place. The optional `replace_all` flag replaces all occurrences when set to True, and its default is False.

```python
{
    "file_path": "/home/dev/app/config.py",
    "old_string": "DEBUG = True",
    "new_string": "DEBUG = False",
}
```